Four kinds of change can restart the Claude API prompt cache: a different model, modified tools, an altered request setting, and an edit to content that was already sent. After a restart, the affected prefix is no longer spared from reprocessing, so the drop in time to first token that a cache read provides is lost for it. An application avoids this by holding its configuration steady across calls and by keeping conversation history append-only, adding new content without touching the old.